**Organization settings > Models and the model picker in Claude Enterprise**

Organization settings > Models is where a model can be disabled for an entire Claude Enterprise organization. A disable there affects everyone, including Owners and Admins, and the model is absent from the model picker, the list members choose a model from. It is one of two possible causes of a missing model. The other is that none of the member's custom roles grant that model.